A date string like `20251013` and an identifier like `skver_01AbCdEfGhIjKlMnOpQrStUv` do the same job on the Claude API, namely pinning a Skill to one version, but they belong to different kinds of Skill. The date style goes with pre-built Anthropic Skills and the `skver_` style with uploaded custom Skills, whereas `latest` works for either. Each is a value for `version`, an optional field of an Agent Skill entry under `container`.